**Asked to rerun a review instead of seeing it launch**

When Claude Code declines to launch a cloud review and asks you to rerun with just the PR number or with no PR reference at all, check whether your request combined a reference with extra words, as `check PR 123 again` does. For the pull request, send the number by itself. For your current branch, drop the reference. This handling belongs to ultrareview (`/code-review ultra`), a research preview feature, and the PR form looks like this:

```text
/code-review ultra 123
```